**`close` and `none` compared**

The matter-workspace skill of the commercial-legal plugin (GitHub repository anthropics/claude-for-legal) has two subcommands that can leave a practitioner with no active matter. The active matter is named on the `Active matter:` line of the practice-level CLAUDE.md, the plugin's practice profile, and each matter lives in a folder named by its slug.

| | `close` | `none` |
|---|---|---|
| Command | `/commercial-legal:matter-workspace close <slug>` | `/commercial-legal:matter-workspace none` |
| Purpose | Archive a matter | Detach and work at practice level |
| First check | Confirms that `matters/<slug>/` exists | No slug to check |
| Log | Appends a "Closed" entry with today's date to `matters/<slug>/history.md` | No log step |
| Folder | Moves `matters/<slug>/` to `matters/_archived/<slug>/` | No move step |
| `Active matter:` line | Reset only if the closed matter was the active one | Always set, with user confirmation |

Where the line is reset, both subcommands write the same value: `none — practice-level context only`. The difference lies in what happens to the matter. `none` changes that single line and confirms with the user, so it suits someone who wants to step away from matter context. `close` ends the matter's active life and relocates its files.

Closing is archiving, not deletion. The skill does not enforce retention, and it treats retention policy as out of scope. Closed matters remain readable for retention and conflicts purposes, but the skill does not run a conflicts check either. Conflicts are the job of the practitioner or the firm, and the intake interview that opens a matter captures only what the user declares.